**Q: I'm a business analyst and new to all this AI tooling. Was there anything in Medgate's Claude Code pilot for people in my role?**

There was. In the pilot at Medgate, a telemedicine provider serving Switzerland and Germany, business analysts used Claude to create comprehensive technical specifications from stakeholder requirements. Anthropic's case study says this ensured that nothing was lost in translation between healthcare professionals, compliance teams and developers. One analyst explained: "Claude helps us bridge the gap between medical requirements and technical implementation. It suggests edge cases we might miss and ensures our specs account for all regulatory scenarios." That description is the analyst's own account of the three-month pilot.